`jwks.type` on a Kubernetes federation issuer selects the source of the JWKS, the keys that Anthropic uses to validate token signatures in Claude API Workload Identity Federation (WIF). A publicly reachable issuer uses this setting:

```json
"jwks": {"type": "discovery"}
```

Its JWKS endpoint must be reachable from the public internet over HTTPS on port 443. When the issuer cannot be reached that way, set `"type": "inline"` and paste the cluster's keys. Many self-managed clusters, with issuer URLs like `https://kubernetes.default.svc.cluster.local`, fall into the `inline` case.